**Guard options stop applying when the guard is left out of the order**

An option such as `allowManagedModsOnly` does nothing on a machine where Claude Code's built-in guard isn't loaded, because the guard, a policy mod that comes with Claude Code, is what the option configures. One way to lose the guard is to write an ordering list in managed settings that names only the organization's own mod (its plugin that runs code inside Claude Code). Adding `sec-default@builtin` to that list, `prependPlugins`, keeps the guard:

```json
{
  "prependPlugins": ["acme-guard@acme-tools", "sec-default@builtin"]
}
```